A change-approval form for a public-transit alert writer asks for before-and-after evidence. The service is leaving its static Claude API key for short-lived tokens, riders depend on it continuously, and the developer needs two checks to attach.

A no-downtime move to Workload Identity Federation, which exchanges an identity provider's JWT for a temporary Anthropic token, uses the CLI command `ant auth status` twice. The first run happens from inside the workload, with federation configured and `ANTHROPIC_API_KEY` still set. Inspecting the SDK's debug logs is an alternative for this check. The API key wins here, as expected, because it sits above the federation tiers in the SDK's credential precedence. The developer then unsets the key everywhere it is injected: CI secrets, container environment and shell profiles. The second run of `ant auth status` confirms that the federation source now wins.